**`served_version_pinned`**

`served_version_pinned` is a field on plugin objects in the Claude Enterprise Plugins API. Its default is `false`, which means the served version (the one members receive) normally follows the newest version.

```json
"served_version_pinned": false
```

The spelling varies by SDK language. The Java and PHP SDKs name it `servedVersionPinned`, while the C# and Go SDKs name it `ServedVersionPinned`.